Nobody has to type memory store paths into the file-tool directory lists when a Claude Managed Agents session runs on a self-hosted SDK worker. The lists in question are `allowed_roots` and `read_only_roots`, which confine the file tools but leave `bash` alone, and the component that fills in each session's memory directories is `EnvironmentWorker`. What you do supply is a suitable machine: a POSIX host (Linux or macOS) where `/mnt/memory` is writable. Windows does not qualify, since memory files are opened with `O_NOFOLLOW`.